**Q: What goes in the params when an MCP client calls `subscriptions/listen`?**

A: In the Model Context Protocol (MCP) specification version 2026-07-28, the params type is `SubscriptionsListenRequestParams`, and both of its fields are required. The first is `_meta`, a `RequestMetaObject` inherited from the general request params. The second is `notifications`, a `SubscriptionFilter` that names the notifications the client opts in to on that stream. A complete request looks like this:

```json
{
  "jsonrpc": "2.0",
  "id": "listen-1",
  "method": "subscriptions/listen",
  "params": {
    "_meta": {
      "io.modelcontextprotocol/protocolVersion": "2026-07-28",
      "io.modelcontextprotocol/clientInfo": {
        "name": "ExampleClient",
        "version": "1.0.0"
      },
      "io.modelcontextprotocol/clientCapabilities": {}
    },
    "notifications": {
      "toolsListChanged": true
    }
  }
}
```

The request opens a long-lived channel for notifications that fall outside the context of any specific request, and the server must not send notification types that the filter leaves out.